**Which field of a Managed Agents `event_delta` holds the new text? I'm porting a parser I wrote for Messages API streaming.**

The fragment is at `delta.content.text`. In a Claude Managed Agents (beta) live preview of an `agent.message`, each delta has this shape:

```json
{"type": "event_delta", "event_id": "sevt_01abc...", "delta": {"type": "content_delta", "index": 0, "content": {"type": "text", "text": "Here is the summary"}}}
```

`event_id` names the message being previewed. Inside `delta` are the type `content_delta`, an `index`, and a `content` object of type `text`.

Expect to modify your parser. This wire format is not Messages API streaming, where the delta type is `content_block_delta`. Accumulator code written for that API does not carry over to Managed Agents unchanged.